The rebalance rationale memo of the portfolio-rebalance-review skill (Claude for Financial Advisors) reserves §3–§5 of its template for the advisor's own reasons: why each change serves the client's interest, why the benefits outweigh the costs, and the alternatives weighed. Claude writes these only as the advisor gave them in the conversation, and otherwise enters "— advisor to complete". The Approval table stays empty, with no name or date, and the memo is never described as approved. Nothing in the review establishes who approved a change, and the advisor and any reviewer the firm requires sign for themselves.